**Q: If I upload our internal plugin in Claude's Organization settings, does it get published for other companies to find?**

No. Adding a plugin or skill of your own in **Organization settings** doesn't publish it anywhere. In a Claude Team or Enterprise organization, the item lands on the **Inventory** tab of **Plugins & skills**, or on the **Plugins** page in the other layout, and it is private to your organization.

From there you set its availability, which decides whether your members see it and how they get it. Open the menu at the end of its row, select **Default access**, and choose **Not available**, **Available to install**, **Installed by default**, or **Required**.